**Where does the Claude Console show whether my EFS bucket is OK?**

*New here. I inherited a workspace that uses our own bucket with Enterprise Frontier Safeguards, and I can't find any status screen.*

Open the Data retention page in the Claude Console, at https://platform.claude.com/data-controls/retention, and make sure **Organization** is selected at the top of the page. The **Storage destinations** list there gives a status for every customer-owned storage bucket, meaning an Amazon S3 or Google Cloud Storage bucket of yours that is used with Enterprise Frontier Safeguards (EFS, in beta).

You'll see one of six labels per bucket: **Needs setup**, **Ready**, **Active**, **Failed last check**, **Draining**, or **Deleting**.